**"Task group is not initialized" in a Python MCP server**

"Task group is not initialized" in the log of a Python MCP server, together with a `500` response, means that you mounted the server's `app` in another app. This applies to Python servers built to upload and download files with Claude through the experimental file transfer extension, `io.modelcontextprotocol/files`. Serve `app` as its own process to fix it.